**Direct-path preflight says a container carries the environment key, but I never put it there. Why?**

One possible cause is an unreadable object. Only `cma-dispatcher` may hold the CMA environment key, so on the direct path (`-claim-mode direct`) preflight fails if any container in the template carries it as an env of that name, a valueFrom, an envFrom, or a mounted Secret or ConfigMap. A Secret or ConfigMap that the check cannot read counts as carrying the key.

The same check fails when a container reads a `kubernetes.io/service-account-token` Secret by mount, envFrom or env valueFrom, and a Secret it cannot read counts as one. It also fails when a container other than `fetch` sets `CMA_DISPATCHER_URL`, `CMA_SA_TOKEN_FILE` or `CMA_CA_FILE`.